**A Claude Code cloud session can't be shared**

Developers working under the unified HIPAA configuration on a Claude Enterprise plan may be able to run cloud sessions but not share one with anyone. Enabling cloud sessions leaves session sharing off, and changing that takes an Owner. The Owner opens Organization settings, goes to the Data and privacy page, and turns on the setting named **Share cloud sessions**.